Students in Mr. Okafor's algebra class keep asking which earlier lessons to review before a hard unit. He already has the answer in visual form: the dependency view that Claude drew when he attached his syllabus and asked which topics depend on which. The map he used to plan the course can serve as a study map for them. He asks Claude to turn the dependency view into an artifact and then shares that artifact with the class. One condition applies: whether and how he can share it depends on his Claude plan. He checks what his plan allows before promising students that they will get the map.